The Zoom Phone webhook migration map, part of the phone skill in the partner-built Zoom plugin for Claude, lists three names for each webhook event. An event's name changes in two steps: the `call_log` part becomes `call_history`, and `call_history` then becomes `call_element`. The deletion event shows the pattern:

```
phone.call_log_deleted -> phone.call_history_deleted -> phone.call_element_deleted
```